**How is the Northwind sample ad policy in claude-cookbooks laid out?**

The "Ad Creative Acceptance Policy" for the fictional Northwind Media Network, example data in the content moderation cookbook of Anthropic's claude-cookbooks repository, consists of numbered clauses grouped into five sections. Section 1, restricted categories, covers alcohol; gambling and betting; financial services; and weight loss, supplements and pharma. Section 2, claims and substantiation, handles superlatives and comparative advertising. Section 3, creative quality, addresses text overlay and identifying the advertiser. Section 4, audience safety, deals with unset minimum ages and depictions of apparent minors. Section 5, regional and channel requirements, has clauses for New Jersey, email, and self-serve accounts. Each clause carries a two-part number, so 3.2, for instance, is the requirement that a brand name or logo be visible.